A prompt template in a Claude prompt evaluation workflow can be a Python f-string with a placeholder where each test input goes:

```python
prompt = f"""
Please answer the user's question:

{question}
"""
```

The `{question}` placeholder is filled with one question at a time from the eval dataset, the collection of sample inputs used for testing. The fixed instruction stays the same while the question changes, so one template yields a complete prompt for every record in the dataset.